**Migration note: moving a Claude Managed Agents workload with async tools between platforms**

Teams that run async tools in Claude Managed Agents on more than one platform need to check the model list first. The feature lets an agent keep working and reply to messages while its tool calls run. It is in beta on three platforms, and the lists differ.

| Model family | Claude API and Claude Models on Google Cloud (Anthropic managed) | Claude Platform on AWS |
| --- | --- | --- |
| Claude Fable | 5.2, 5.1, 5 | 5.2, 5.1, 5 |
| Claude Mythos | 5.2, 5.1, 5 | Not listed |
| Claude Opus | 5.6, 5.5, 5, 4.8 | 5.6, 5.5, 5, 4.8 |
| Claude Sonnet | 5.6, 5.5, 5 | 5.6, 5.5, 5 |
| Claude Haiku | 5.5 | 5.5 |

An agent on Claude Mythos 5.1 that moves to Claude Platform on AWS therefore needs a different model, such as Claude Fable 5.1 or Claude Opus 5.6.

Next, confirm that the new code path enables the feature. Async tools are chosen per session, at creation. The request that creates the session includes this field:

```json
{"async_tools": {"type": "enabled"}}
```

The request also needs the beta header `managed-agents-2026-04-01`. Because the setting covers only the session being created, each new session that should use async tools sends the field.

Finally, remember the sessions left behind. Sessions are stateful resources, and a transcript persists until you delete it. The feature is not eligible for zero data retention (ZDR), with a single exception: self-hosted Managed Agents under Legacy ZDR.